An HR systems specialist is compiling a staff directory from Zoom. His script loops over employee IDs and looks up each person separately, so the number of calls grows with every hire.

The rate-limiting guide in the partner-built Zoom plugin (Anthropic's knowledge-work-plugins repository) advises fetching users in bulk through a paginated list endpoint, one that returns many records per page:

```javascript
// DON'T: Fetch users one by one (N API calls)
for (const id of userIds) {
  const user = await zoom.request('GET', `/users/${id}`);
}

// DO: Fetch in bulk (1 API call per page)
const allUsers = await zoom.request('GET', '/users?page_size=300');
```

The reason is the call count. Requesting `GET /users/${id}` for each user costs N API calls for N users. Requesting `GET /users?page_size=300` costs one API call per page, which leaves more of the account's shared rate limit for other work.